A code review service sends pull requests to Claude with the advisor tool included, and its developer wants to measure each request before sending it. The first attempt with `messages/count_tokens` succeeds, and the developer is about to log the number as the full size of the review.

That label would overstate what was measured. The advisor tool is the one server tool that Claude's token counting endpoint supports; others, like web search or code execution, return an error. When the advisor tool is in the request, however, the count covers only the first sampling call of the executor, the model carrying out the request. Whatever follows that first call lies outside the returned `input_tokens` value. The service can log the figure as the input size of the executor's opening call, and look to the `usage` object in the Messages API response for tokens used.